A fitness studio's developer books classes through the Zoom plugin's `createMeetingForUser` example and notices that members land in a waiting room and join muted. He wants to know which choices were made for him and how to change one.

When `meetingInfo` leaves them out, the function uses `type` 2 (Scheduled), `duration` 60 and `timezone` 'UTC'. Its settings block reads:

```javascript
settings: {
  host_video: true,
  participant_video: true,
  join_before_host: false,
  mute_upon_entry: true,
  waiting_room: true,
  ...meetingInfo.settings
}
```

Because `...meetingInfo.settings` is spread last, anything he passes there replaces the default. To let members straight in, he would include `settings: { waiting_room: false }` in `meetingInfo`, and the other four defaults stay as they are.